**Token math with SDK-only tracing and compaction**

*We only turned on OpenTelemetry in the Anthropic SDK, with no API tracing. The API also compacts context on our long Messages API conversations. What do I add up?*

Select the `anthropic.messages.create` spans whose kind is `CLIENT`, and total `gen_ai.usage.input_tokens` and `gen_ai.usage.output_tokens` on them. When the Claude API compacts a request's context, add two more attributes from the same span: `anthropic.usage.compaction.input_tokens` and `anthropic.usage.compaction.output_tokens`. This method applies only to requests that have no API spans. If you later set up API tracing, count requests that have API spans from `anthropic.model_request`, `anthropic.compaction`, and `anthropic.session.outcome_evaluation` spans, and skip their client spans.